**Pasted a batch snippet, now half the types are unresolved**

*A teammate sent me C# code for Claude's Message Batches API without the top of the file. My editor underlines `BatchCreateParams`, `TextBlock`, `.OfType` and `Task.Delay`. What imports go up there?*

A complete C# program that creates a message batch, polls it and prints the results starts with six directives, three for the Anthropic SDK and three for .NET:

```csharp
using System;
using System.Linq;
using System.Threading.Tasks;
using Anthropic;
using Anthropic.Models.Messages;
using Anthropic.Models.Messages.Batches;
```

The SDK namespaces are `Anthropic`, `Anthropic.Models.Messages` and `Anthropic.Models.Messages.Batches`, and importing a parent namespace doesn't import the nested ones. On the .NET side, `System` covers `Console` and `TimeSpan`, `System.Linq` covers `Select` and `OfType`, and `System.Threading.Tasks` covers `Task.Delay`.